Despite its name, `allow_package_managers` (Java and PHP: `allowPackageManagers`; C# and Go: `AllowPackageManagers`) covers code hosts in addition to package registries. Setting it to `true` in a Claude Managed Agents (beta) cloud environment with `limited` networking lets the sandbox reach `github.com`, `api.github.com`, `codeload.github.com`, `raw.githubusercontent.com`, `objects.githubusercontent.com`, `release-assets.githubusercontent.com`, `gitlab.com` and `bitbucket.org`. When the agent handles untrusted input, a prompt injection (instructions hidden in content the agent reads) that succeeds could send sandbox files out through one of these hosts.